Claude Code's cleanup of local session data has two limits that the HIPAA settings example README warns about. It runs only when Claude Code runs, and it never deletes auto memory. Local data can therefore outlive the retention period that an organization sets with `cleanupPeriodDays`, which the example file `settings-hipaa.json` sets to 30 days.